Work that must happen before a Claude API request is sent goes in the first part of an Anthropic SDK middleware, and work on the response goes in the second part. At the end, the middleware returns a response, either the one it received or a substitute. The statement separating the two parts forwards the request down the chain. That statement is the call to the next handler, written `call_next(request)` in Python and `next(request)` in TypeScript.